Resumable Messages, a beta feature of the Claude Messages API, changes how a paused turn is continued. When a request enables it and the response has the stop reason `pause_turn` (a server-tool loop reached its iteration limit), the application continues with the response's resumption token. A continuation request that enables Resumable Messages but carries no token can return a 400 error.